**Q: How should I model the data my Python MCP tools return? I'd like each field to carry an explanation.**

The Model Context Protocol (MCP) Python server tutorial, which requires Python MCP SDK 2.4.0 or higher, uses pydantic `BaseModel` classes and gives every field a description through `Field`:

```python
from pydantic import BaseModel, Field


class Alert(BaseModel):
    """One active weather alert."""

    event: str = Field(description="The kind of weather event")
    area: str = Field(description="The area the alert covers")
    severity: str = Field(description="How severe the event is")
    description: str = Field(description="What is happening")
    instructions: str = Field(description="What people in the area should do")


class Alerts(BaseModel):
    """Active weather alerts for a US state."""

    alerts: list[Alert] = Field(description="Active alerts, empty if there are none")
```

Models can nest: `Alerts` wraps a list of `Alert` objects. `pydantic` is installed along with the `mcp` package.